After a console exporter has been created for printing Anthropic Go SDK spans, the next job is building an OpenTelemetry tracer provider from it and arranging for that provider to be shut down later. The exporter outputs spans, and the provider creates them. The package involved is `go.opentelemetry.io/otel/sdk/trace`, imported under the alias `sdktrace`. From it come `NewTracerProvider` and `WithSyncer`, and `defer provider.Shutdown(ctx)` covers the shutdown:

```go
provider := sdktrace.NewTracerProvider(sdktrace.WithSyncer(exporter))
defer provider.Shutdown(ctx)
```